Anthropic's Claude Enterprise plan, as listed on the Mercado Libre case study page, offers security, compliance and admin controls for a whole team. The price is US$20 plus tax per seat per month, billed annually. Usage is billed as you go at API rates, based on what the team uses. An annual commitment is required, and the minimum is 20 seats. Usage limits apply, and price and plans are subject to change at Anthropic's discretion.